Two pieces of work by the same creator can end up with different decisions about AI. A learner reaches those separate outcomes by first putting their practice into words, then examining the work through the course's lenses, and finally applying Delegation and Diligence. Claude Academy's AI Fluency for Creative Work course calls this sequence the full analytical flow and assembles it in the lesson "Putting It All Together".